**Q: My Managed Agent uses several MCP servers and one is failing. How do I find which one, and whether it's the connection or the auth?**

Check the `session.error` events. Managed Agents (beta, Claude API) reports MCP problems with two error types: `mcp_connection_failed_error` when it failed to connect to an MCP server, and `mcp_authentication_failed_error` when authentication to an MCP server failed. Both include `mcp_server_name`, which identifies the affected server, along with `message` and `retry_status`. The `error` object looks like this:

```json
{
  "type": "mcp_authentication_failed_error",
  "mcp_server_name": "...",
  "message": "...",
  "retry_status": { "type": "retrying" }
}
```

So `type` tells you the kind of failure, `mcp_server_name` tells you the server, and `retry_status` (`retrying`, `exhausted` or `terminal`) tells you what to do next.